**Q: My `.claude/agents/` folder is getting messy. If I sort the files into subfolders, will Claude Code still find them, and do I then have to call them by path?**

Subfolders work, and the way you call the subagents stays the same. Claude Code scans both `.claude/agents/` (project subagents) and `~/.claude/agents/` (user subagents) recursively, so you can group definitions into folders such as `agents/review/` or `agents/research/`.

In these two scopes, the subdirectory path has no effect on how a subagent is identified or invoked. Identity comes only from the `name` field in the file's YAML frontmatter, so keep `name` values unique across subfolders. Plugins differ: a subfolder inside a plugin's `agents/` directory does become part of the subagent's scoped identifier.